**Pushes work, so why is there also a vault?**

*Our Claude Managed Agents session pushes branches fine with the token on the repo resource. The Python example I copied also has `vault_ids`. Redundant?*

Not if the agent uses the GitHub MCP server, for instance to open pull requests. Two separate credentials are involved:

- `authorization_token` on the `github_repository` resource is the repository clone token. An Anthropic-side git proxy injects it for `git pull` and `git push`.
- The GitHub MCP OAuth credential sits in a vault, passed as `vault_ids=[vault_id]` to `client.beta.sessions.create`.

The clone token is not the MCP authentication. In a pull request workflow, the branch push via `bash` relies on `authorization_token`, and the MCP `create_pull_request` tool authenticates through the vault. Keep both.